Your observability platform shows the rest of your service, and you would like its Claude API traffic to appear there too. For code built on the Anthropic TypeScript SDK, the route has two parts. First, the application registers a tracer provider, which is the condition for the SDK to emit spans, one per request sent. Second, those spans are forwarded to the platform. The standard that this SDK feature uses is OpenTelemetry.